Five statistics (max, 75th percentile, median, 25th percentile and min) must summarize the peer group in a valuation produced with Anthropic's initiating-coverage skill, and the comparable company analysis itself can never be left out. A stripped-down DCF (discounted cash flow) lacking sensitivity is equally unacceptable; the sensitivity tab must vary both terminal growth and WACC, the weighted average cost of capital, across multiple scenarios. Any price target needs research and a specific methodology behind it. The financial-services repository places these instructions to Claude under Task 3, Valuation Analysis.